Return allowlists and return blocklists are covered by six tools, three for each kind of list. For blocklists, the names are `add_return_blocklist`, `list_return_blocklist`, and `remove_return_blocklist`; for allowlists, they are `add_return_allowlist`, `list_return_allowlist`, and `remove_return_allowlist`. These six appear in the tool list of AfterShip Post-Purchase, the Claude marketplace plugin that connects a user's AfterShip data to Claude.